A tutoring site shows Claude's answers word by word as they arrive. Now and then an answer breaks off halfway, yet Tomás's monitoring records status 200 and counts the call as a success.

This follows from how errors work on a streaming call to the Claude API's Messages API (`POST /v1/messages`). The endpoint's error codes and their HTTP statuses apply when the API rejects the request before the stream starts. After the stream has started, the response status is already 200, so a later error travels through the stream itself and has no status of its own.

Tomás therefore has to inspect errors inside the stream. He identifies each one by `error.details.error_code` when it has one, and by `error.type` otherwise. In Python, with the parsed `error` object:

```python
details = error.get("details") or {}
kind = details.get("error_code") or error["type"]
```